Whether a team is writing its first computer use integration on the Claude API or moving one over from `computer_20251124` to `computer_toolset_20260801`, it needs a program that does the same work, and the implementation guidance covers both cases. That program sends the actions Claude requests to the environment, where the application runs them, and carries screenshots and command outputs back to Claude. The cycle repeats without user input and sits at the core of computer use under the name agent loop.